**Questions before your first call to the Claude Tag Bundle plugins endpoints**

*What is a Bundle, and why would it hold plugins?*
A Claude Tag Bundle is attached to Slack channels and workspaces, and it gives Claude tools in those places. A Bundle can also load plugins into Claude's sessions. A plugin contributes components such as skills, hooks, and MCP servers, which is how each team's workflows reach Claude in Slack.

*Can any organization call these endpoints?*
No. The Claude Tag API is limited to Claude Enterprise organizations. It is in beta, and its beta header is `experimental-claude-tag-2026-10-21`.

*Which jobs are the endpoints meant for?*
Three jobs fit well: keeping the list of plugins that Claude loads in Slack under version control, handing a plugin to a team from a pipeline, and making a plugin stop loading in Slack.

*Can I upload a new plugin or edit one through them?*
Uploading a plugin and changing its contents belong to the Plugins API. The Bundle endpoints read and change which plugins a Bundle lists.

*What credentials and identifiers do I need?*
Meet the Claude Tag API prerequisites first. Then get the Bundle's ID, which begins with `capp_`, and put an Enterprise Admin API key in `ANTHROPIC_API_KEY`. Each scope on the key unlocks one task:

| Scope | Task |
|---|---|
| `read:claude_tag` | Read a Bundle's plugins |
| `write:claude_tag` | Change a Bundle's plugins |
| `read:plugins` | Find your organization's plugin IDs |

*Is one of those scopes more sensitive than the others?*
A key with `write:claude_tag` alone can add a plugin, and therefore add code to sessions, so limit who holds such a key.